The Quran.ai plugin in the Claude marketplace grounds its responses in three kinds of Quranic material, according to its listing: verified Arabic Quran text, translations, and authentic tafsir, the term for commentary that explains the Quran. The listing states that this material comes directly from the canonical sources of quran.com and quran.org, the latter being the site of Quran Foundation.